**Health badge: Not enough data and Not live**

Not enough data and Not live are two statuses of the health badge (beta) for a Claude directory server in the developer portal, and neither reports an error level. Not enough data means that request errors have not been measured yet; metrics update daily. Not live means that the server has not been published yet, and health appears only after publication.